Every quarter a frontend developer proposes refreshing two small screens, and every quarter the ticket slides, because the screens sit on older code and moving them costs more than the redesign seems worth.

Bubble, a no-code app development platform, had tickets like that. Its Claude customer case study says the Notes panel and the style variables subtab in the Bubble editor had been sitting on the backlog because the migration work wasn't justified. The team used Claude Code to move the frontend from jQuery to SolidJS and to implement the new designs. That lowered the bar enough that the team actually shipped the work. The case study lists this jQuery-to-SolidJS migration among backlog items that were previously not worth the effort, which gives the developer a specific precedent to cite.